**Our shared database runs PostgreSQL 15. Can self-hosted Claude Managed Agents on Kubernetes use it, or do the Helm charts bring their own?**

Neither works. The requirement is PostgreSQL 16 or later, reachable from the cluster, and you supply it yourself, because the database stays outside both Helm charts.

The release archive holds two charts that together run the whole stack on the cluster:

- `cma-server` applies the database schema and runs two servers behind a Kubernetes Service, in the namespace `cma-server`.
- `cma-sandboxes` runs the dispatcher and the sandbox pods where agents' tools execute, in the namespace `cma`.

Upgrade that database or provision one on version 16 or later, and make sure the cluster can reach it. The `cma-server` chart applies the schema to it.